Claude Platform API keys are unaffected by the June 15, 2026 change that brings a monthly Agent SDK credit to Claude Pro, Max, Team, and Enterprise subscription plans. Anyone who uses the Claude Agent SDK with such a key continues on pay-as-you-go billing as before. These users do not receive the Agent SDK monthly credit.